Is there any platform where a reasoning token budget on Claude Opus 4.6 or Claude Sonnet 4.6 counts as available? None lists it that way. The Claude API, Claude Platform on AWS, Amazon Bedrock (bedrock-runtime), Microsoft Foundry hosted on Anthropic and both the Google managed and Anthropic managed forms of Claude Models on Google Cloud all mark it deprecated. Amazon Bedrock without bedrock-runtime and Azure-hosted Foundry do not list these models for it at all. The Messages API feature in question is extended thinking, `thinking.type: "enabled"` with `budget_tokens`.